Marta maintains a web shop's backend and often leaves Claude Code working through a long refactor while she sits in meetings. Her CLAUDE.md file, the project's instruction file for Claude, says "always format after editing." Most files come back tidy, but now and then one slips through unformatted.

The line in CLAUDE.md is a request. Claude usually follows it, and on a long run that nobody is watching, "usually" leaves gaps. What Marta needs is a hook: deterministic code that Claude Code runs at a fixed point in its agentic loop. Because the code runs at that point regardless, it guarantees the behavior, and Claude can't skip it.

For formatting, the usual event is PostToolUse, which fires after a successful tool call. Marta registers her formatter there in a settings file such as `.claude/settings.json`, then runs `/hooks` to confirm that it is registered.